A hard-coded list in a warehouse voice-picking app records which Claude models may be told to skip their initial reasoning. Someone has to edit it by hand for each new model, and it is usually stale.

The Models API can replace the list. The request setting in question is `thinking: {type: "between_tools"}`, which turns off up-front thinking. On October 15, 2026, the Models API gained a field reporting whether each model accepts it: `capabilities.thinking.types.between_tools`. Both endpoints return it:

```
GET /v1/models
GET /v1/models/{model_id}
```

The app can call the first at startup to cover every model, or the second for the one model it is about to use, and send the setting only when the field shows that the model accepts it.